A logistics company runs its agent on its own infrastructure and wants a nightly job that reviews delivery routes. The developer plans three attachments: notes carried over between runs, a spreadsheet of depots, and the GitHub repository containing the routing code.

A scheduled deployment in Claude Managed Agents (beta) starts the nightly sessions, but the type of environment limits what it can attach. A deployment that targets a self-hosted environment can attach memory stores, so one can be used for the notes. The `file` and `github_repository` resources require a cloud environment.

That leaves the developer with a decision. If the spreadsheet and repository must be attached as `file` and `github_repository` resources, the deployment has to target a cloud environment. If the deployment stays self-hosted, memory stores can be attached and those two resource types cannot.